**Keeping ID tokens out of an MCP server**

An ID token is never an acceptable credential for an OAuth-protected Model Context Protocol (MCP) server, which should take access tokens only. One test is available when your authorization server follows RFC 9068: look for the value `at+jwt` or `application/at+jwt`. Many authorization servers put something else there, which is why the MCP authorization guide's examples skip the test. The place to look for that value is the token's `typ` header.